A school-office automation has Claude work in a desktop timetable program and on a district website. The routing code switches on the tool's name alone, and its replies, built by a generic helper, are refused by the API.

On the Claude API, a `tool_use` block (tool request) for a member of the computer use or browser use toolset has an extra field, `toolset_name`, valued `"computer"` or `"browser"`. Its `name` is the member being called, such as `screenshot` or `navigate`. Routing should look at both fields.

The answer must carry the same `toolset_name`, and a member result without it is rejected:

```json
{
  "type": "tool_result",
  "tool_use_id": "toolu_01",
  "toolset_name": "browser",
  "content": [{ "type": "text", "text": "Page loaded" }]
}
```

Member results may hold only `text` and `image` blocks, plus one `browser_state` block for browser use.